**How do I end one user's Sign in with Claude link from Python?**

POST JSON to the revocation endpoint with the user's newest refresh token as `token`, your `client_id`, and client authentication. This beta example uses `httpx` and a client assertion read from a file:

```python
import os
from pathlib import Path

import httpx

assertion = Path(os.environ["CLIENT_ASSERTION_FILE"]).read_text().strip()

response = httpx.post(
    "https://auth.claude.com/v1/oauth/revoke",
    json={
        "token": os.environ["USER_REFRESH_TOKEN"],
        "client_id": "clid_01ABcDeFgHiJkLmNoPqRsTuV",
        "client_assertion_type": "urn:ietf:params:oauth:client-assertion-type:jwt-bearer",
        "client_assertion": assertion,
    },
    timeout=10,
)
if not response.is_success:
    try:
        error = response.json().get("error")
    except ValueError:
        error = None
    code = error if isinstance(error, str) else ""
    raise RuntimeError(f"Revoke failed: {response.status_code} {code}")

print(response.json()["revoked_connection_ids"])
```

Substitute your own client ID. On failure, the code reports only the status code and the `error` code, which keeps the response body out of your logs. An unlink can't be undone.